**Catching add-on changes that arrive with a GKE upgrade**

On GKE, the Agent Sandbox add-on moves to a new version when Google upgrades it with the cluster. Operators of self-hosted Claude Managed Agents sandboxes need a way to notice that a schema or an admission policy is now different. A dry-run creation of a sandbox, along with a read of the template in its stored form, exposes either change as a failed check. The tool that does both, and that should follow each cluster upgrade, is `preflight`.